At a logistics company, an IT administrator named Tomasz keeps a private spreadsheet of Claude help links, sorted under headings he made up himself. Finance asks him about invoices, department heads ask about usage, and new admins ask where to begin. Keeping the spreadsheet tidy has become a chore.

The Claude Help Center already sorts this material by topic. Its "Team and Enterprise plans" collection is divided into seven sub-collections, which are smaller groups of articles:

- Plan overviews
- Get started
- Billing
- Admin management
- Analytics and usage
- Capabilities
- Security and compliance

Tomasz can open https://support.claude.com/en/collections/9387370-team-and-enterprise-plans and match each request to a heading. He points finance to Billing, department heads to Analytics and usage, and new administrators to Get started and Admin management. One link to the collection page puts all seven headings in front of a colleague.